# Configuration review: folder limits beside a `managed-settings.json` file

**The change.** An administrator of Claude Desktop on third-party (3P) sets `allowedWorkspaceFolders` to list the folders that Claude works in, and `blockReadsOutsideWorkingDirectories` to limit reads. The target is Code, the embedded Claude Code interface. The same devices already have a `managed-settings.json` file for Claude Code.

**Comment 1: the file competes with these keys.** It is one of four ways to configure Claude Code directly. The others are an OS configuration profile for Claude Code, a Windows registry policy under `HKLM\SOFTWARE\Policies\ClaudeCode`, and, with the Claude API as the inference provider, server-managed settings. By default, its presence makes Claude Code ignore Claude Desktop's managed policy, such as the sandbox, unless the session gets `code` settings from a Claude apps gateway.

**Comment 2: merge the policies.** Add this key to the file:

```json
{
  "parentSettingsBehavior": "merge"
}
```

It layers Claude Desktop's values under the Claude Code policy. It requires Claude Code v2.1.133 or later, which Claude Desktop on 3P includes. Server-managed settings, a gateway, and a `policyHelper` work differently.

**Comment 3: check the side effects.** With `"merge"`, `sandbox.filesystem.allowManagedReadPathsOnly` and `allowManagedPermissionRulesOnly` weaken `blockReadsOutsideWorkingDirectories`, so leave both out of the Claude Code policy. If `managedMcpServers` lists a server or `allowedPluginMcpServers` is set, the merge also stops sessions from loading MCP servers that users add to Claude Code.

**Comment 4: test it.** On a test device with Claude Desktop 5.1231.0 or later, open a new Code session and watch for `Your organization's policy isn't fully applied on this computer`. Part of the policy can be missing even when that message is absent.